A board chair receives a clean-looking write-up of Tuesday's meeting from the chief of staff and asks whether the board can simply approve it. No lawyer has read it yet.

The board-minutes skill in Anthropic's corporate-legal plugin tells Claude to add a final pre-adoption note to the draft for this situation:

> This is a draft for attorney review, not adopted minutes. Adopted minutes are the official record of board action and carry legal consequences — a licensed attorney reviews, edits, and takes professional responsibility before adoption. Do not adopt this draft unreviewed.

The note gives its own reason: adoption turns the text into the official record of what the board did, with legal consequences. The chief of staff's next step is to send the draft to a licensed attorney, who reviews and edits it and takes professional responsibility. The note is stripped from the document before adoption.